Following the customer support agent guide, a developer builds a chatbot with Claude that is intelligent and context-aware. The stated aim of such a chatbot is to enhance customer support interactions. Anthropic publishes this guide as one of its in-depth production guides for common Claude use cases, separate from the ticket routing guide, which deals with classifying and routing support tickets at scale.